**Q: Which fields should my eval write out for each test case so it works with `/claude-api hillclimb`?**

Four things per case, on every run:

- the full transcript
- `model`
- `usage`, meaning the input, output and cache token counts
- the grade dict, which holds the grader's result for that case

An aggregate score alone is not enough. Hill-climbing a Claude-powered app means running the eval, reading the failures, changing something and running again, and it depends on reading actual transcripts instead of pattern-matching on summary statistics. A runner that saves only an overall average, or only a pass/fail flag per case, needs to be extended to persist all four before the loop starts.